Giving Model Context Protocol (MCP) servers the expressive power of JSON Schema 2020-12 while keeping backward compatibility with existing implementations called for relaxing three tool fields. Those fields are the argument schema `inputSchema`, the result schema `outputSchema`, and the structured result value `structuredContent`. The proposal that loosens all three is SEP-2106, created on 2026-01-06 and now Final. Later protocol changes are absent from it, so the current MCP specification and its changelog take precedence.